While reviewing a colleague's pull request, Dmitri notices that a URL was copied from a sample walkthrough, and he wants to know which file to trust for the exact spelling of a path.

In the Zoom plugin of Anthropic's `anthropics/knowledge-work-plugins` repository, the answer for phone number work is `skills/rest-api/references/number-management.md`. That file is meant for endpoint discovery and inventory for the Zoom Number Management API, and its methods and paths are generated from the official Zoom API Hub `paths` object.

The file draws a line about the neighbouring folder: `../examples/` is for orchestration patterns and is not the canonical source of path names. Dmitri should check the URL against the inventory, where for instance listing SIP groups is GET `/number_management/sip_groups`, and keep the examples for orchestration patterns.